**Filling two policies into a labeled prompt in Python**

An online shop's app needs to send Claude its instructions along with two returns policies, each clearly labeled. It keeps `{old_policy}` and `{new_policy}` as placeholders, swaps in the real policy text before sending, and surrounds each of the three parts with its own pair of angle-bracket labels.

```python
prompt = f"""<instructions>
Summarize the new text of our returns policy in two sentences
for the help center. The old text is there for background.
</instructions>

<old_policy>
{old_policy}
</old_policy>

<new_policy>
{new_policy}
</new_policy>"""
```

This Claude Platform pattern is a Python f-string structured with XML tags.